**Skills and deterministic code compared**

Anthropic's guide "The AI investment firm" describes two ways in which investment firms put Claude to work on their processes. One is the skill, a set of instructions that Claude follows much like an employee would. The other is deterministic code, a program in which the same data always gets the same answer.

| | Skill | Deterministic code |
|---|---|---|
| Kind of task | A senior person's method | A rule-based calculation with exactly one right answer |
| Examples in the guide | Building a model, clearing a break | Whether a position breaches a risk limit, how much an investor owes in fees |
| Author | Senior people write it down | Claude can write the program and the tests that check it |
| Claude's later part | Follows the instructions | Looks into problems that the program flags |
| Stated benefit | The whole team can work from it, and the firm can improve it over time | Answers are repeatable, and the logic can be tested and audited |

Skills affect how staff spend their time. They hold the firm's best practices, so junior employees are spared from starting at zero, while senior employees give more time to judgment calls and coaching than to checking junior work.

With exact calculations, the code produces the answer, and Claude has a part both before and after it runs. Beforehand, Claude can write the program along with its tests. Afterward, when the program flags a problem such as a limit breach, Claude investigates and explains which trades caused it.